`safeguards_storage` and its partner field `transcripts_storage` point at one shared bucket in the Admin API request that turns on Enterprise Frontier Safeguards (EFS) for an existing Claude Platform workspace. That one request attaches the bucket and also turns off Anthropic Human Review. The spelling depends on the SDK language:

| Language | Field names |
| --- | --- |
| Java, PHP | `safeguardsStorage`, `transcriptsStorage` |
| C#, Go | `SafeguardsStorage`, `TranscriptsStorage` |

The base names used by the Admin API are the snake_case forms.